Reviewing last week's breakdowns, a maintenance manager sees some marked as safety matters and others not. A bare yes or no does not tell him what the judgment rested on.

The downtime record in the claude-for-manufacturing plugin (anthropics/claude-plugins-official) pairs its required boolean `safety_flagged` with `safety_reason`, a string or null that is required when `safety_flagged` is set. The reason states which trigger applies, together with its evidence. The triggers come from the part titled "What counts as a safety implication" in the SKILL.md of the `breakdown-diagnosis` skill, which emits the record for `daily-production-report`. When the flag is false, the field reads "none of the safety triggers shown". So the manager finds either a named trigger with evidence or that fixed phrase. The contract's example of a spindle failure is the second case:

```yaml
safety_flagged: false
safety_reason: "none of the safety triggers shown"
```